**`ANTHROPIC_API_KEY` in the server's `.env`**

`ANTHROPIC_API_KEY`, as written in the `.env` file of a self-hosted Claude Managed Agents Compose stack, holds the Claude API key that the server uses for model calls. You create that key in the Claude Console and paste it over the `sk-ant-...` placeholder. It is not the credential that applications present to your server. They send `CMA_SERVER__API_KEY`, a separate value generated locally.

```bash
ANTHROPIC_API_KEY=sk-ant-...
CMA_SERVER__API_KEY=$(openssl rand -hex 32)
```